**Which name differences should stop an attempt?**

When the name that comes back from the Claude API is not the name an eval sent, the harness has a decision to make. An alias resolving to its snapshot as documented is acceptable. A provider fallback or a capacity reroute is not, and the attempt has to fail loudly, since such a swap might show up nowhere else. Usage or billing records, if the provider offers them, support a single comparison against the aggregate. The per-call test uses the response's `model` field.